Generating a reply, counting tokens and calling the Models endpoints are all that a customer's OAuth access token can do in Claude Platform Linked billing (beta). The token works on `/v1/messages`, `/v1/chat/completions`, `/v1/messages/count_tokens` and the Models endpoints, and nowhere else. For the first two, presenting the token is enough to charge its customer, which makes both the `anthropic-user-profile-id` header and `billing_policy` unnecessary.